**Claude Managed Agents as an option for large, repetitive jobs**

Claude Managed Agents, which is in beta on Claude Platform, is another way to build a large job that could also be written on the Messages API. The kind of job in question repeats the same step across many items. Two cases fall outside this use: small jobs, and jobs that need no more than one call to the model for each item. For those, Managed Agents is not the suggested alternative to the Messages API.